**Managed settings: the top of Claude Code's precedence**

Managed settings are what an organization deploys to Claude Code through a `managed-settings.json` file, an MDM policy, or server-managed settings. They hold the highest precedence, and nothing in your own settings files or in `--settings` overrides a managed key. Two exceptions exist. A flag such as `--model` can change some managed keys for one session. For a few security-sensitive keys, Claude Code honors a stricter value from a lower level over the managed value.